A bookkeeper for a mining business is onboarding wallets on four networks into Tres Finance. His Bitcoin addresses begin in different ways, some with `1`, some with `3` and some with `bc1`, and he is unsure which will be accepted.

All three forms are valid under the address rules of the tres-wallets-upload skill, part of the TRES Finance plugin for Claude Code. BITCOIN addresses may be P2PKH (`1...`), P2SH (`3...`) or Bech32 (`bc1...`), with a length of 25–62 characters. SOLANA addresses must be Base58 strings of 32–44 characters. TRON addresses start with `T`, and TEZOS addresses start with `tz1`, `tz2` or `tz3`; in both, 33 more characters follow.

```
SOLANA: ^[1-9A-HJ-NP-Za-km-z]{32,44}$
TRON:   ^T[1-9A-HJ-NP-Za-km-z]{33}$
TEZOS:  ^tz[123][1-9A-HJ-NP-Za-km-z]{33}$
```

Claude checks these patterns during validation, before it shows the upload preview.